A founder building a developer tool is tempted to check code with a long list of hand-written rules and asks whether another company has already tried that route. CodeRabbit did, before it adopted Claude for its code review platform. Anthropic's case study recounts that CodeRabbit began from an observation: traditional code review tools weren't keeping pace with modern development velocity. The company experimented with rule-based systems and with basic machine learning models. From those experiments it concluded that it needed an AI solution that could truly understand three things: code semantics (what the code means), programming patterns and developer intent. CodeRabbit then evaluated multiple AI models and chose Claude. The founder can read this as one company's experience with code review, in which rules and basic models came first and were judged insufficient.